**Naming sessions, adding context, and trimming block messages**

Three things a Claude Code prompt hook might want each map to an output field of `UserPromptSubmit`. To title a session automatically based on what the prompt says, return `sessionTitle`. To give Claude an extra string along with the prompt, return `additionalContext`. To keep the submitted text out of the message shown when the hook blocks a prompt, return `"suppressOriginalPrompt": true`. That last field only affects the message: local files such as prompt history can still contain the prompt.